**Q: I restored `data/` from backup on a Docker Compose host running our Claude Enterprise MCP tunnel. How do I deal with the server certificate possibly being stale?**

A restored server certificate can be expired. Go down this list and stop at the first case that matches:

1. **You supply your own server certificate:** copy the current one in, using the copy command from the certificate setup procedure.
2. **The machine is an added host:** copy the certificate over from the first host.
3. **The machine is the first host:** run the renewal command from the deployment directory.

```bash
docker compose run --rm -T setup renew-cert --output=dir:/data --renew-before=720h
```

Order matters: a first host that uses your own server certificate falls under case 1, so it gets the copy and not the renewal. Afterward, create both containers again.